An outage-investigation agent pulls server logs and a service map through tools, and old tool output gets cleared to keep the conversation small. Since its move from Claude Opus 5.5 to Claude Opus 5.6, it sometimes reaches the final report without the service map that it fetched in step two.

The clearing is done by context editing, a beta feature. Claude 5.5 and earlier models get a warning before context editing clears tool results. Claude Opus 5.6 gets no such warning.

First check whether the agent saves the results it needs in time, for example by storing them with the memory tool. If it doesn't, list the tools that return those results in context editing's `exclude_tools` option. Here the developer would add the tool that returns the service map and leave out the bulky log tool, whose older results the agent no longer needs.